**`false` and `"MODEL_PROVIDER_UNSPECIFIED"`: where these values go**

Together, these two values switch off Google's data retention and data sharing for a single Claude model, as Enterprise Frontier Safeguards (EFS, beta) requires in linked Google Cloud projects. `false` belongs to `claudeFeatureConfig.advancedAiEnabled`, the string belongs to `dataSharingEnabledProvider`, and `updateMask` lists both fields. Send them once per project, model, and endpoint that has either setting on, after consulting your account team if you use the Cyber Verification Program. The receiving call is `setPublisherModelConfig`, shown for the `us` endpoint:

```bash
curl "https://aiplatform.us.rep.googleapis.com/v1beta1/projects/PROJECT_ID/locations/us/publishers/anthropic/models/MODEL:setPublisherModelConfig" \
  -H "Authorization: Bearer $(gcloud auth print-access-token)" \
  -H "content-type: application/json" \
  -d '{
    "publisherModelConfig": {
      "claudeFeatureConfig": {"advancedAiEnabled": false},
      "dataSharingEnabledProvider": "MODEL_PROVIDER_UNSPECIFIED"
    },
    "updateMask": "claudeFeatureConfig.advancedAiEnabled,dataSharingEnabledProvider"
  }'
```